# Access boundaries in Claude centralized management: questions and answers

Centralized management, offered in beta on Claude Enterprise plans, adds a console at admin.claude.com for the parent organization (the company) that sits above its child organizations (individual Claude organizations).

**Does enrolling combine our organizations?**
No. Every child remains its own organization behind a hard data boundary, with the users, roles and projects it had.

**What do child organization admins still decide?**
Everything inside their organization: users, roles, organization settings, and security controls at the organization level, for example IP allowlisting and session duration. They can't view or alter parent-level settings such as single sign-on (SSO) enforcement.

**Can a parent owner or admin enter any child organization?**
Not through the parent role, which neither makes them a member nor lets them sign in. To work in a child organization they have to be added like anyone else.

**What cross-organization view do they have?**
The Organizations page lists all children together, showing the type and ID of each. Through the API, parent owners and admins can also audit configuration and view compliance data across child organizations.

**Who manages Compliance API keys?**
Parent owners and admins create parent-level keys on the API keys page. From that page they can also see, disable and delete parent-level keys that originated in any child organization. Children haven't lost the ability to create keys for their own organization.

**Can we stop employees from creating new organizations with a company email address?**
Restrict organization creation does this for verified domains. It is in the Security section of the Organizations page and blocks new organizations, personal accounts included.